Each time a student leaves Farida's tutoring room and comes back, the page reacts to the same event twice. She built the room on the Zoom Video SDK for Web, and a deployment update is scheduled soon.

The cleanup step of the Video SDK Web preflight runbook, which ships in the Zoom plugin for Claude, covers her symptom. It says to leave or end the session, release helper and client resources, and remove listeners to avoid duplicate callbacks on rejoin. Farida should therefore check that her leave path takes down the listeners that were registered at startup.

That step also addresses upgrades. SDK version compatibility should be re-checked before deployment updates, so Farida adds that check ahead of her scheduled rollout.